The `--transform` flag gives the `ant` CLI a query for extracting fields from a Claude API response. Because the query is built into `ant`, a pipeline has no need for an extra utility such as `jq` to pull values out. The flag belongs to a broader set of response features in the CLI, which offers both output formatting and response filtering.